# Reading old Claude Code network errors: a version reference

Several Claude Code network failures changed their wording across releases. Logs and bug reports from older versions can be matched to the current messages with this list.

**Before v2.1.208: `API Error: Truncated event message received`.** On Amazon Bedrock, a gateway that transformed the streaming response produced this error after the entire response had been buffered. Later versions report the same misconfiguration with a message such as `Bedrock streaming response has content-type "text/event-stream"; expected "application/vnd.amazon.eventstream"`. An intermediary that re-emits the stream as server-sent events often causes it. The gateway must forward the `InvokeModelWithResponseStream` response body and its `Content-Type` header without changes.

**Before v2.1.239: no message at all.** When a streaming response from the model provider completed with no usable data, Claude Code retried without streaming and said nothing. It still re-sends such a request without streaming to complete the turn, and it now prints `Streaming response ended before any complete data was received. Retrying without streaming.` The warning appears a single time per session and never outside interactive sessions.

**Before v2.1.273: shorter certificate errors.** The messages for `UNABLE_TO_GET_ISSUER_CERT_LOCALLY` and `SELF_SIGNED_CERT_IN_CHAIN` both ended at `Check your proxy or corporate SSL certificates`. They omitted the OpenSSL code and the hint about `NODE_EXTRA_CA_CERTS`, the variable that points Claude Code at a CA bundle.

**Before v2.1.361: a different opening for self-signed chains.** The `SELF_SIGNED_CERT_IN_CHAIN` message began with `Unable to connect to API: Self-signed certificate detected`. It now starts this way:

```text
Unable to connect to API: SSL certificate verification failed (SELF_SIGNED_CERT_IN_CHAIN). The certificate isn't trusted. ...
```